**Which cache level reacts when page captures come and go?**

The messages level does. On the Claude API, switching images from absent to present, or from present to absent, invalidates the messages cache, the final level in the prompt cache's `tools`, `system`, `messages` order. Screenshots are images, which makes this rule relevant to the browser use tool: its caching consideration is that screenshot presence affects the messages cache. A developer who sees lost message-level cache hits in a browser use conversation can check whether image presence changed between requests.